**My first POST to an MCP server URL failed. When does that mean it's an old SSE-style server, and how do I confirm?**

Two conditions must both hold. The status is `400 Bad Request`, `404 Not Found` or `405 Method Not Allowed`, and the body is not a recognized modern JSON-RPC error. A modern Model Context Protocol (MCP) server returns such an error for an unsupported version, an unknown method or a header-validation failure.

When both hold, issue a GET to the same URL, expecting a Server-Sent Events (SSE) stream whose first event is `endpoint`. Once `endpoint` arrives, your client can assume that the server runs the deprecated HTTP+SSE transport from protocol version 2024-11-05 rather than Streamable HTTP, and should use that transport for all subsequent communication.